**SCIM directory replacement and Claude Code group configurations**

Replacing a SCIM directory affects Claude Code group configurations, the per-group server-managed settings offered on Enterprise plans. SCIM is one way groups get synced from an identity provider. Configurations for the old directory's groups don't carry over to the new directory's groups. An Owner or Primary Owner has to add them again with **Add configuration** under **Organization settings > Claude Code > Managed settings** on claude.ai.